**When the Microsoft 365 connector accesses your data**

The Microsoft 365 connector is used on your request. Claude accesses Microsoft 365 in two situations: when you ask, and when a scheduled task that you set up needs it. You can disconnect at any time to remove Claude's access, using the steps for your account type. For a personal Microsoft account, the permission you gave Claude remains active in your Microsoft account after disconnecting until you remove it there.